**Q: Oops. A typo in my prompt template went out in every request of a Message Batch that I just created with the Anthropic Python SDK. Is there a way to call it off?**

Yes. A Message Batch, which is a group of Claude Messages API requests processed asynchronously, has a cancel method that takes the batch ID:

```python
import anthropic

client = anthropic.Anthropic()

cancelled = client.messages.batches.cancel(message_batch.id)
print(f"Status: {cancelled.processing_status}")  # "canceling"
```

Here `message_batch` is the object that `client.messages.batches.create()` returned. The call hands back a batch object whose `processing_status` reads `"canceling"`, spelled with one "l". That string differs from `"canceled"`, which is one of the values of `result.result.type` on an individual request's result, next to `"succeeded"`, `"errored"` and `"expired"`.